**Restoring plugin hooks when Claude Desktop tells you what to do**

Sometimes Claude Desktop supplies the fix for plugin hooks that were left behind in an SSH session. Two actions get the hooks running: carry out the step that Desktop shows, and then open a new session. This applies when you see `<plugin> runs without its hooks on <host>` accompanied by a step, where `<plugin>` stands for the plugin and `<host>` for the remote machine. Organizations that depend on a hook to block actions should have an administrator define that hook on the remote machine.